A translation agency keeps its clients' localization strings in GitHub repositories and wants an assistant that can work with them. The developer knows the address of GitHub's tool server but is unsure how many pieces of setup the agent needs.

In the Anthropic Java SDK, Claude Managed Agents (beta, under `client.beta()`) takes two matching calls on `AgentCreateParams.builder()`. The first, `addMcpServer`, declares the MCP server, an outside provider of tools, by giving it a name and URL. The second, `addTool`, adds that server's toolset and refers to it by the same name.

```java
var agent = client.beta().agents().create(AgentCreateParams.builder()
    .name("Localization Assistant")
    .model(BetaManagedAgentsModel.of("claude-opus-5-6"))
    .addMcpServer(BetaManagedAgentsUrlMcpServerParams.builder()
        .name("github")
        .url("https://api.githubcopilot.com/mcp/")
        .build())
    .addTool(BetaManagedAgentsMcpToolsetParams.builder()
        .mcpServerName("github")
        .build())
    .build());
```

The string `"github"` appears in both `name` and `mcpServerName`. No authentication belongs in this definition; credentials are stored in a vault that the session attaches.